`bun run stdio`, `bun run http` and `bun run typecheck` are the three commands listed in the CLAUDE.md of the Managed Agents MCP server (TypeScript) quickstart. The first runs the server for Claude Desktop and Claude Code, the second runs it for claude.ai, and the third type-checks the project.

```
bun run stdio
bun run http
bun run typecheck
```